A Claude 4 or later model may look into the `/memories` directory before beginning a task even though the user never asked it to. It may also write its findings into files under that path while working, then open them in a subsequent conversation to continue where it stopped. This behavior is automatic once the Claude API's memory tool is enabled, which a request does by listing `{"type": "memory_20250818", "name": "memory"}` in `tools`.